After updating Claude Code, Felix found that his mod no longer painted its picture behind the conversation in the Desktop app's Code tab. The mod still calls `$.ui.backdrop`.

Claude Code v2.1.319 removed `$.ui.backdrop` and replaced it with `$.theme.set` and `$.theme.clear`. Felix has two calls to migrate. `$.ui.backdrop({ id: 'your-backdrop' })` becomes a `$.theme.set` call, and `$.ui.backdrop(undefined)` becomes `$.theme.clear()`.

```javascript
// Was: $.ui.backdrop({ id: 'your-backdrop' })
// v2.1.323 or later form:
await $.theme.set({ backdrop: { scene: 'your-backdrop' }, overrideColorScheme: 'dark' })

// Was: $.ui.backdrop(undefined)
await $.theme.clear()
```

He should watch the second one: `$.theme.clear()` removes a backdrop set by any mod, not only his. On versions before v2.1.323, the field is `id` instead of `scene`, and `overrideColorScheme` goes inside `backdrop` as `colorScheme`.